"Keep it brief and don't overdo it" appears in every prompt of a museum audio-guide script writer, as the developer's attempt to limit spending on Claude Opus 5.6. The Claude Messages API has a direct control for this: effort, which governs how many tokens Claude spends on a response. Effort is always on in the Messages API. A request that omits it runs at the model's default level, and a request that sets `output_config.effort` runs at the chosen one. This Python SDK call uses `medium`:

```python
client = anthropic.Anthropic()

response = client.messages.create(
    model="claude-opus-5-6",
    max_tokens=4096,
    messages=[{"role": "user", "content": "Write a script for the dinosaur hall"}],
    output_config={"effort": "medium"},
)
```

Higher levels spend more tokens for more capability, and lower ones give up some capability for faster, cheaper responses.